**Can a small cron job stay on a deprecated Claude model?**

*We moved the main app already. A nightly script still uses the deprecated model, and it barely sends traffic. Leave it?*

Move it too. Migration means shifting all usage to the recommended replacement, or to another active model, before the retirement date. After a Claude model is retired, requests to it fail, and that includes the script's.

Anthropic's advice for the script is the same as for the app. Test thoroughly on the new model well before the retirement date so you can measure how it performs on your tasks. Update the code as soon as possible. Check the deprecation documentation regularly for updates, and contact the support team if you need help with the migration or have questions.